Restarting from baseline is the step to consider in eval hill-climbing when a grader fix overturns earlier results for a Claude-powered app. After every variant is re-graded from stored outputs, two outcomes trigger it: the variant ranking flipped, or the best variant's lead over baseline (the starting version) collapsed to noise. Either one means the prior rounds were tuned to the wrong signal. A before/after table of the grades is shown along with the proposal to restart.